Archiving the Claude Code workspace in a Console organization affects sign-in. After an admin archives it, a user who signs in through the Console can't get an API key, because Claude Code is unable to create one. The user then sees "Claude Code has been disabled for your organization. Contact your organization administrator."